# Reconciliation worksheet: 12 of 17 by API, 14 of 18 on screen

An administrator has two figures for one organization. One comes from the summary line of the Security posture page. The other was calculated from the Compliance API call `GET /v1/compliance/organizations/{organization_id}/security_posture`, which lists security controls, each with a `status` and a `rating`, but supplies no score and no counts.

**Step 1: confirm the arithmetic.** Suppose the response has 20 entries.

| `rating` | Entries | In passed | In total |
| --- | --- | --- | --- |
| `passed` | 12 | 12 | 12 |
| `failed` | 3 | 0 | 3 |
| `not_attested`, other statuses | 2 | 0 | 2 |
| `not_attested`, with `status` `attestation_not_enabled` | 1 | 0 | 0 |
| `descriptive` | 2 | 0 | 0 |

The result is 12 of 17, counted by the summary line's own rule. The `attestation_not_enabled` entry stays out because the page labels it Descriptive, even though the response rates it `not_attested`.

**Step 2: list what could explain the gap.**

- *A labeling difference.* When an automatic check fails while a Completed attestation is in effect, the page says Passed and the response says `failed`. One such control would account for one missing pass. The `failed` entries can also include controls attested as Failed (`control_failed`).
- *An omitted control.* The page counts some controls that the response leaves out, which can reduce both numbers.
- *Timing.* The request and the page load each evaluated every control afresh. A setting may have changed in between, or been unreadable for only one of them.

**Step 3: leave the figure alone.** These are possible explanations, and they do not justify adding passes. The response does not name omitted controls, and they must never be counted as Passed. Checking `id` values against earlier responses reveals a control that disappeared, but not one that was never listed.